Partway through preparing an expression dataset, a bioinformatician at a small biotech company hits errors that complain about a sparse matrix. He wants to know whether his data is wrong or only stored the wrong way. The troubleshooting table in the scvi-tools data preparation reference, part of Anthropic's Bio-Research plugin, attributes sparse matrix errors to an incompatible format. Its solution is to convert the main matrix of the AnnData object to an array:

```python
adata.X = adata.X.toarray()
```

The line overwrites `adata.X` with the converted version. Sparse storage is not ruled out in general: the same reference says the required raw integer counts, in `adata.X` or `adata.layers["counts"]`, are OK in sparse form. The conversion is the remedy for cases where such errors appear.